**Automation Anywhere Code: an overview**

Automation Anywhere Code is a plugin listed in the Claude marketplace. Its listing says that it builds, runs, tests and maintains Automation Anywhere solutions. The work starts from one of two kinds of input: a request written in plain language, or a design document, which may be a PDD (Process Design Document) or an SDD. The plugin operates directly in the user's Control Room, and it does so through the Control Room API.

The central object that the plugin produces is the Process. A Process can hold forms, approvals, decisions and AI agent steps, and it calls API Tasks and TaskBots for Windows/macOS. Beyond Processes, the plugin's scope covers AI Skills, AI Agents, Document Automation and schedules. One structural rule applies to all of this work: according to the listing, every solution is built inside a Process so that it can grow.

Three supporting features come with the plugin. Guided onboarding is the first, a build playbook is the second, and a self-improving learnings log is the third.

Automation Anywhere Code ships with four skills, named build, explain, improve and onboarding. Their names indicate the division of labor: one creates solutions, one documents an existing Process, one deals with what the plugin has learned, and one handles the initial connection to Control Room.